**Decision Guide: Choosing a Tool or Adding Knowledge?**

These questions draw on Anthropic's "The Complete Guide to Building Skills for Claude" and help separate its fourth and fifth skill patterns. MCP refers to a connected service whose tools a skill can call.

**First, is the use case problem-first or tool-first?** The guide compares the two to visits to Home Depot. You might arrive saying "I need to fix a kitchen cabinet" and be pointed to the right tools, or you might pick out a new drill and ask how to use it for your specific job. Most skills lean one way, according to the guide, and identifying the framing makes it easier to pick a pattern.

**Does the same outcome need different tools depending on context?** If so, consider Pattern 4, context-aware tool selection. The guide's sample file-storage skill checks file type and size and routes each file accordingly:

- Large files (>10MB) go to a cloud storage MCP.
- Collaborative docs go to a Notion/Docs MCP.
- Code files go to a GitHub MCP.
- Temporary files stay in local storage.

Afterward the skill explains to the user why that storage was chosen. The pattern's key techniques are clear decision criteria, fallback options, and transparency about choices.

**Does the skill add specialized knowledge beyond tool access?** That condition points to Pattern 5, domain-specific intelligence. For this pattern the guide lists four techniques: domain expertise embedded in logic, compliance before action, comprehensive documentation, and clear governance.